# Choosing how to connect Atlassian to Claude Tag

Claude Tag has three routes to Jira and Confluence. Two questions pick the right one: where the Atlassian instance is hosted, and whether the organization requires API tokens with scopes.

| Situation | Route |
|---|---|
| Atlassian Cloud, token without scopes | The **Jira & Confluence** entry |
| Atlassian Cloud, tokens with scopes required | A gateway connector inside a new bundle |
| Atlassian Data Center (self-hosted) | A custom connector with the **Bearer** credential type |

**Atlassian Cloud without scopes.** Use the **Jira & Confluence** entry. One credential serves both products on the same site, and wherever the connector is on, Claude can search and read Confluence pages as well as read, update and comment on Jira issues. The token has to be created without scopes.

**Atlassian Cloud with scopes.** A token with scopes works only at Atlassian's gateway, `api.atlassian.com`, and a site's own hostname won't accept it. Service account tokens fall under the same rule. An organization that requires such tokens skips the **Jira & Confluence** entry and connects through the gateway, placing the gateway connector in a new bundle. A bundle holds connectors and has a list of places where it applies. That list starts empty, so no channel can use the token until the admin picks a workspace or channel.

**Data Center.** A self-hosted instance authenticates with a personal access token sent as a Bearer header, which is why the **Jira & Confluence** entry doesn't cover it. Add a custom connector, choose **Bearer** as the credential type, and enter the instance's hostname under **Allowed websites**. In an Anthropic-hosted environment, the instance must be reachable from the public internet.